**"The transcript is the source of truth"**

"The transcript is the source of truth" is the principle shared by every append-only fix for preserved thinking on the Claude API. On models such as Claude Fable 5.2, a `thinking` block's `signature` records the `system` prompt, the `tools` and the messages that came before it, and the API requires a match when the transcript returns. In practice the principle sets a direction for new information: whatever the model must learn later is appended at the tail of the conversation, and nothing is written back into the head.